A bike-share company's developer writes a helper that lists Claude add-ons and takes an optional argument for which city subsidiary to read. What happens when a caller leaves it blank?

In the Plugins API for Claude Enterprise, the answer depends on the key. When a `GET` request omits the `organization_id` query parameter, the key reads the organization it was created in. For such a key, a blank argument can simply drop the parameter:

```
GET /v1/organizations/plugins
```

A key with no organization of its own has no default to fall back on and must always pass `organization_id`. When the helper runs with that kind of key, the argument should be mandatory.

The API requires an Enterprise Admin API key or another key with an accepted read scope, and it is unavailable to Claude Console organizations or those with HIPAA readiness enabled.